A plain pass or fail is too coarse for Mateo, who maintains a data-import service. He wants his approval rules to tell a review with nothing open from one with minor remarks, and both from one with serious problems outstanding.

In Claude Approvals (public beta on Team and Enterprise plans), rules in `.claude/approvals.yml` can read classifiers, which are named questions about a change. The prebuilt `claude/code_review` answers `pass` or `fail` depending on whether Code Review finished with an Important finding open. For more detail, a rule can read `claude/code_review.severity`, the severity of the review's open findings. It has three possible values:

- `none`
- `minimal`
- `high`

Mateo writes `claude/code_review.severity` in place of the plain classifier name and compares it with one of those values in the rule's condition. It describes the findings that are open.